**We edit the shopping agent's skills, prompt and tool definitions in commerce-agents fairly often. What keeps the Managed Agents version from drifting away from them?**

Each piece in Anthropic's commerce-agents repository stays in step by a different route. The shopping agent's manifest references `../../skills/`, so an edit to a skill reaches the next deploy. Two parts are derived: `system.md` comes from `shopping_agent.prompt`, and the custom tools in `agent.yaml` come from `shopping_agent.tools.registry`. The script `scripts/check.py` compares both with the modules they derive from, and it checks the tool lists in the `shopping-agent/managed-agents` README the same way. The storefront MCP server reads its tool descriptions from the registry at startup.